**Walkthrough: widening a Claude Tag Bundle to `acme/*`**

A team's Bundle grants write access to `acme/api` and read-only access to `acme/docs`. The team now wants Claude to write to every repository that the GitHub App reaches in `acme`. The tool is Update Bundle Repositories in the Claude Tag API, a beta (header `experimental-claude-tag-2026-10-21`) for Claude Enterprise organizations only.

*First attempt:*

```json
{ "repositories": ["acme/*", "acme/api"] }
```

This breaks the rule that the write access list can't pair `owner/*` with a repository of that owner. One refused entry sinks the request, so nothing is stored.

*Second attempt:*

```json
{ "repositories": ["acme/*"] }
```

A current read doesn't return `acme/*` in this list, which makes it an added entry. With a single list in the request, an added entry can't cover a repository held in the other list, and the Bundle holds `acme/docs` as read-only.

*Third attempt:*

```json
{
  "repositories": ["acme/*"],
  "read_only_repositories": []
}
```

Both lists are present, as a move between lists requires. Leaving `acme/docs` in the read-only list would fail, because that list can't name something the write access list covers in the same request. The remaining condition is that `acme` is a connected GitHub organization.

*A side effect.* Some access isn't shown in the lists, survives even the clearing of both, and is changed in claude.ai. Adding `owner/*` is the lone exception: this request drops access to any `acme` repositories that the GitHub App stopped reaching.

*Going back.* Narrowing `acme/*` to `acme/api` later also counts as adding an entry, so the GitHub App must reach `acme/api` at that time.